Inside a `configs` entry of `agent_toolset_20260401`, the Claude Managed Agents built-in toolset, `type` is optional on the way in and guaranteed on the way out. It repeats the value of `name`, the field that identifies the built-in tool, so the server infers it when a request omits it. Responses always contain it. Entries for `web_search` and `web_fetch` accept web settings as well. These two request entries mean the same thing:

```json
{ "name": "grep", "enabled": false }
{ "name": "grep", "type": "grep", "enabled": false }
```